# Glossary: identifiers that matter when a deployment with grants changes version

These entries apply to self-hosted Claude Managed Agents deployments that use workload authorization grants.

**Workload authorization grants (WAG).** A beta part of agent identity. The server signs a short-lived JWT for an agent and trades it at an authorization server for an OAuth access token, which the agent uses with a protected MCP server.

**`agent_identity.wag`.** The server setting for grants. It is one of two settings that can block startup after a rollback: a release numbered 0.17 or earlier can't start if it is set.

**`client_id`.** A setting under `agent_identity.wag`, and the second startup blocker. Any release that lacks `client_id` there can't start when it is set.

**`agent_identity.direct.audiences`.** A setting to inspect in the old release during a rollback. It must hold neither the issuer URL nor the token endpoint of any authorization server. With either value present, an MCP server could offer an agent token there as a grant.

**`self-hosted-2026-12-01`.** A value of the `anthropic-beta` header, needed by the request that adds a `wag` credential to a vault. Releases up to and including 0.17 refuse it on environment and skill requests. API clients therefore stop sending it when the deployment rolls back to such a release.

**`CHANGELOG.md`.** The file in a new release that the operator reads before upgrading, looking for changes to grants. Whatever changed is then passed on to the administrator of each authorization server.